# Three questions that pick an earlier computer use version

Claude's computer use tool, which provides screenshot, mouse, and keyboard control, has two versions older than `computer_toolset_20260801`. Both are in beta. Answer these questions in order when you want to use one of them.

**1. Which model will you call?**

- Choose `computer_20251124` for Claude Fable 5.1, Fable 5, Mythos 5.1, Mythos 5, Opus 5, Opus 4.8, Opus 4.7, Opus 4.6, Opus 4.5, Sonnet 5, or Sonnet 4.6.
- Choose `computer_20250124` for Claude Haiku 4.5, Sonnet 4.5, Sonnet 4, Opus 4.1, or Opus 4.
- For Claude Fable 5.2, Mythos 5.2, Opus 5.5, Sonnet 5.5, or Haiku 5.5, see the Bedrock case in question 2.

**2. Which platform hosts it?**

- On Anthropic-operated platforms, Opus 4.5 is deprecated, and Sonnet 4.5, Sonnet 4, Opus 4.1, and Opus 4 are retired.
- Partner-operated platforms set retirement schedules of their own.
- On Amazon Bedrock, Fable 5.2, Mythos 5.2, Opus 5.5, Sonnet 5.5, and Haiku 5.5 also accept `computer_20251124`. Opus 5.5 on the Claude API behaves differently: it takes only the toolset and answers earlier versions with a 400 error.

**3. How does the beta value travel?**

Every request must carry it: `computer-use-2025-11-24` for `computer_20251124`, or `computer-use-2025-01-24` for `computer_20250124`.

- Over HTTP, it normally goes in the `anthropic-beta` header.
- With an SDK, use the beta namespace and supply `betas`. The equivalents are `Betas` for Go and C#, `.addBeta()` for Java, and `.add_beta()` for Rust.
- With Amazon Bedrock's InvokeModel API (`bedrock-runtime`), put `computer-use-2025-11-24` in the `anthropic_beta` array of the request body instead of in a header.